**Briefing: questions before assigning bulk work to Claude Haiku 5.5**

*What kind of work is it meant for?* Anthropic built Claude Haiku 5.5 for jobs that run at high volume and where cost is a constraint. Classification, summaries, subagent tasks and database queries are the examples the company names.

*What does it cost?* There are two price tiers, divided by prompt length and measured in tokens, the units in which text is counted. A prompt under 100K tokens is billed at $0.10 per million input tokens and $0.50 per million output tokens. For a prompt over 100K tokens, the input rate is $0.50 per million and the output rate is $2.50 per million, five times the lower tier in each case.

*Does the model think before it answers?* Claude Haiku 5.5 supports adaptive thinking, which works with the effort parameter and is on by default. As a result, thinking blocks can appear at the start of a response. Anthropic lists this among the ways that code written for Claude Haiku 4.5 can break. A classifier that reads its label from the first block of the response is the sort of code to check.

*Can an existing Claude Haiku 4.5 request be reused unchanged?* It may fail. On Claude Haiku 5.5, the sampling settings `temperature`, `top_p` and `top_k` can return a 400 error. So can manual extended thinking with `budget_tokens`, and so can assistant message prefill, the practice of writing the start of the assistant's message in the request.